**New to RevOps here. If I ask Claude something like "query Snowflake" with the Deepline plugin added, which skill is meant to handle it?**

The deepline-analytics skill. In the Deepline plugin's Claude marketplace listing, it is described as triggering on phrases like 'query Snowflake'. Its scope is answering questions with Deepline about business analytics, RevOps, GTM (go-to-market) metrics, pipeline, revenue, funnel, customers or the warehouse. A question about how your pipeline or funnel is performing, or one that needs warehouse data, falls within what deepline-analytics is listed for.